An agent, then a session, then a message: that is the order in the web console of a self-hosted Claude Managed Agents server. The agent comes from **Agents** and **Create agent**, with a name and a starting point like **Blank agent**. The session comes from **Start session** on the agent's page, where you pick an environment that a worker is polling and confirm with **Create session**. The message is typed into the box at the bottom of the session's page.